After taking over from a colleague, a deputy general counsel knows that something in the team's saved privacy settings needs changing but can't remember how those settings are organized or what they currently say.

The `/privacy-legal:customize` skill, part of the privacy-legal plugin in Anthropic's claude-for-legal repository, tells Claude to show a customizable map before asking anything. The map lists what is in the practice profile, with a one-line summary of each current value, in nine groups: Company / who you are, Risk posture, People, DPA playbook, Privacy policy commitments, PIA house style, DSAR process, Workflow and Integrations. DPA means data processing agreement, PIA privacy impact assessment and DSAR data subject access request.

The skill then has Claude ask: "What would you like to adjust? Pick a section, or describe the change in your own words."